**Timing of an MCP SEP's conformance scenario**

The conformance scenario of a Model Context Protocol (MCP) Specification Enhancement Proposal (SEP) is a scenario in the MCP conformance repository that is tagged with the SEP number. Writing it before Core Maintainer review is encouraged but not required. For a Standards Track SEP that introduces or modifies observable protocol behavior, the firm condition comes later: the scenario has to exist and pass against the SEP's reference implementation before the SEP can reach `final`.